# Pocket Reference: OpenTelemetry Snippets for the Anthropic Python SDK

Keep this card nearby when you trace Claude API calls from Python. A *span* records one operation, and a *tracer provider* is the OpenTelemetry object that spans are created through.

**Spans on the console.** Attach a console exporter to a provider and register that provider. The `messages.create` call that follows is traced.

```python
from anthropic import Anthropic
from opentelemetry import trace
from opentelemetry.sdk.trace import TracerProvider
from opentelemetry.sdk.trace.export import ConsoleSpanExporter, SimpleSpanProcessor

provider = TracerProvider()
provider.add_span_processor(SimpleSpanProcessor(ConsoleSpanExporter()))
trace.set_tracer_provider(provider)

client = Anthropic()
client.messages.create(
    model="claude-opus-5-6",
    max_tokens=1024,
    messages=[{"role": "user", "content": "Hello, Claude"}],
)
```

**A provider chosen by name.** The snippet above uses the first of two routes: registration with `trace.set_tracer_provider(provider)` plus a plain `Anthropic()`. The second route hands a particular provider to one client through the `tracer_provider` key of `open_telemetry`. The same dict can switch on content recording. Watch the nesting, because `content_mode` lives inside `traces`.

```python
client = Anthropic(
    open_telemetry={"tracer_provider": provider, "traces": {"content_mode": "content"}}
)
```

**A conversation ID for one request.** `conversation_id` is another key of `open_telemetry`. Since `with_options()` gives back a copy of the client, the ID can be limited to the request made on that copy. The override replaces the option in full, which is why the existing value is unpacked first.

```python
client.with_options(
    open_telemetry={**client.open_telemetry, "conversation_id": "conv_42"}
).messages.create(
    model="claude-opus-5-6",
    max_tokens=1024,
    messages=[{"role": "user", "content": "Hello, Claude"}],
)
```